**Returning the path from a WorktreeCreate command hook**

A WorktreeCreate hook with `type: "command"` tells Claude Code where the new worktree is by printing the path as the last non-empty line of stdout. Claude Code strips ANSI escape codes before it reads that line, and shell startup banners printed ahead of the final `echo` are ignored. Any other output from the hook should be redirected to stderr:

```bash
svn checkout https://svn.example.com/repo/trunk "$DIR" >&2 && echo "$DIR"
```

Here `>&2` sends the checkout output to stderr, and `$DIR` holds the new directory's path.